Follow-up emails get drafted within 30 minutes of a call ending, according to a customer quoted when Anthropic announced Claude Sheets, Claude Whiteboards and upgraded interactive connectors. The same customer described its CSMs walking into calls prepared, using live dashboards in Claude that surface what matters for each call and whom to contact next. The data behind those dashboards is pulled from HubSpot.